A media holding company has several Claude Enterprise organizations under one parent organization. A developer wants a single report of all the teams that determine staff permissions, and she assumes each organization keeps a private set of teams.

The Admin API resource is groups. Groups connect members to custom roles, an approach called role-based access control, abbreviated `rbac` in paths such as `/v1/organizations/rbac_groups` and in scope names. A group is not the property of one organization. It belongs to the parent organization and every organization beneath it.

What she sees depends on her Enterprise Admin API key. A key for one organization can hold `read:rbac_groups` and `write:rbac_groups`, and it reaches the groups available to that organization. A key that works across all organizations reaches every group. For a company-wide report she uses the second kind with `read:rbac_groups` and calls `GET /v1/organizations/rbac_groups`.